A student named Kofi is adding a video call to his Unity capstone project. He knows roughly which calls he needs but cannot decide which comes first. The Unity Session Join Pattern, an example in the video-sdk skill of the Zoom plugin (in the anthropics/knowledge-work-plugins repository), lays out an order for joining a Zoom Video SDK session:

1. Fetch a token with `await tokenClient.FetchVideoToken(sessionName, userName)`.
2. Initialize the SDK with `zoomSdk.Initialize(initParams)`.
3. Subscribe to the join event with `zoomSdk.OnSessionJoin += HandleSessionJoin`.
4. Join with `zoomSdk.JoinSession(sessionName, userName, token)`.
5. Start audio with `zoomSdk.GetAudioHelper().StartAudio()`, then video with `zoomSdk.GetVideoHelper().StartVideo()`.

The token has to be in hand before step four, since `JoinSession` takes it as its third argument. The same `sessionName` and `userName` values go to both the token request and the join call.